A QA engineer has checks to add for some hand-written code in Anthropic's Rust client library. She has a fake server that two test groups will share, and one check changes state for the whole running process. She needs to know where each piece goes.

According to the CLAUDE.md of anthropics/anthropic-sdk-rust, hand-written tests form one binary, `tests/helpers.rs`, with a folder for each subject. Her ordinary checks go into the folder for their subject. Shared fakes and fixtures are in `tests/common`, which is where her fake server belongs.

The check that changes process-wide state is the one exception. A test gets a file of its own only if it sets process-wide state, so that check is separated, while the rest stay in the single binary.